One category might dominate an eval for a Claude API application, or many cases might be the same question with a few words changed. A small amount of code can reveal both. It loads the whole case set and reports the rates of exact and near duplication, how evenly labels or categories are represented, how long the prompts run and how long the expected answers run. Producing these figures is part of tier 1 of a case-set audit, the programmatic checks over the full set.